# Troubleshooting: a Claude stream is open but little content appears

Several normal behaviors of the Claude Messages API can make a streamed response look stalled or empty.

## Symptom: `thinking_delta` events contain an empty string

**Likely cause:** the thinking display setting, which controls the text carried by thinking deltas, is `"omitted"`. That value sends no text, and Claude 4.7 and later models and Claude Mythos Preview use it by default. A thinking block with reasoning behind it still emits at least one empty `thinking_delta` and then its signature.

**Also possible:** the block has text that hasn't started yet, because text-bearing blocks can begin with empty deltas.

**Fix:** use `"summarized"` to receive a summary of the reasoning.

## Symptom: the summary arrives late

With `"summarized"`, delivery varies by model. The summary may stream while thinking is underway, or it may come only after reasoning finishes.

## Symptom: `"updates"` shows less text than expected

This beta setting carries nothing but the progress updates written between tool calls, and only some models write them. Blocks holding reasoning stream an empty `thinking` string and a signature, just as they do with `"omitted"`. For short labels describing the current work, the other beta setting, `"titles"`, streams thinking titles, with no more than one in any delta.

## Symptom: pauses in the middle of a tool call

**Likely cause:** default buffering of tool arguments. The API waits until a key and value in the `tool_use` block's `input` are complete, and only then sends them, split across multiple `content_block_delta` events of partial JSON. Events can therefore be delayed while a value is being generated, and a burst of chunks follows the pause.